Lena's Windows bot joins sales calls as an ordinary participant and has to ask for permission to record. She needs to learn when the request is answered and when permission is later taken away.

Four methods in the `MeetingRecordingCtrlEventListener` template deal with recording privileges. The template is in the Windows Meeting SDK reference of the partner-built Zoom plugin, in Anthropic's knowledge-work-plugins repository. Two methods take a boolean: `onRecordPrivilegeChanged(bool bCanRec)` reports the privilege as granted or revoked, and `onLocalRecordingPrivilegeResponse(bool bAccept)` reports the local recording privilege as accepted or denied.

```cpp
void MeetingRecordingCtrlEventListener::onRecordPrivilegeChanged(bool bCanRec) {
    std::cout << "Recording privilege: " << (bCanRec ? "granted" : "revoked") << std::endl;
}
```

The other two print a request status: `onRecordingPrivilegeRequestStatus(RequestRecPrivilegeStatus status)` and `onLocalRecordingPrivilegeRequestStatus(RequestLocalRecordingStatus status)`. They use different status types, so the signatures are not interchangeable. All four only log in the template, leaving Lena to add her bot's reaction.